**Glossary: terms for thinking on the Claude API**

**Thinking.** The work Claude carries out before giving its answer. It is a stable feature.

**Effort.** A setting that determines how many tokens Claude spends across a full response. Its reach is wider than thinking, but it covers thinking, since both the frequency and the depth of Claude's reasoning fall under it.

**`adaptive`.** A thinking type. It is not one of the effort levels, and it should not be used as one.

**Adaptive thinking.** The mode in which Claude itself determines, request by request, whether to think. Its visible result is an uneven conversation: one turn may include thinking while the next does not.

**Thinking block.** The part of a response that carries thinking. The text inside is a summary and not the raw reasoning. A model other than the one answering produces that summary from Claude's full thinking, preserving the key ideas.

**`display`.** The thinking setting that controls how much thinking text is shown.

**`"omitted"`.** A `display` value under which the API sends no thinking text in front of a streamed answer. The answer can start sooner as a result. The charge is unaffected, because the full thinking is still billed.

**Zero data retention (ZDR).** An arrangement for which the thinking feature is eligible. The eligibility has a limit: restrictions apply to Covered Models.